**DeepResearch Bench II priced with and without prompt caching**

DeepResearch Bench II is one of the benchmarks Anthropic priced both with and without the prompt caching discount. The cost per task:

| Model | Without caching | With caching |
| --- | --- | --- |
| Claude Fable 5.1 | $40.58 USD | $5.64 USD |
| Claude Sonnet 5.5 | $5.13 USD | $1.05 USD |

These runs read 89% to 93% of their input tokens from the cache. The figures are Anthropic-internal and directional, not guarantees, so another workload on Claude Platform may see a different saving.